Priya joined a logistics company as its platform engineer and wants a list of the environments her team has set up with Anthropic, pulled into her infrastructure code rather than copied by hand. The Anthropic Terraform provider, which manages an Anthropic organization and Claude Managed Agents resources as code, includes a data source for this: `anthropic_beta_environments`. It returns environments in a read-only list attribute called `items`.

The provider is in public beta, so breaking changes may require updates to her configuration. Its only official source address is `anthropics/anthropic`, and `terraform init` installs it from the Terraform Registry.

```hcl
terraform {
  required_providers {
    anthropic = {
      source = "anthropics/anthropic"
    }
  }
}

data "anthropic_beta_environments" "all" {}

output "environments" {
  value = data.anthropic_beta_environments.all.items
}
```

Because `items` is read-only, Priya reads values from it and does not set them.